Voltn's connector for Claude handles several organizing tasks inside a user's space on the Voltn file sharing platform. Claude can create folders, upload notes that it has written, and rename, move and copy files. Deletion is excluded: according to the connector's marketplace listing, it never deletes files or folders.